The Workload Authorization Grant draft specification, identified as draft-carleton-workload-authz-grant and published at `https://datatracker.ietf.org/doc/draft-carleton-workload-authz-grant/`, is the basis for the identity token that Claude Tag presents through Federated agent access. The draft is not the final authority for a verifier, though. Wherever it differs from Claude Tag's own identity token reference, the verifier's settings should follow the Claude Tag reference. A verifier should also always check the token's subject, because one issuer serves every Claude Tag organization.